An array result, an either-or input and a bare numeric result each have a demo tool showing what SEP-2106 enabled for Model Context Protocol (MCP) servers. In that order, the tools are `get-weather-forecast`, `find-by-id-or-name` and `get-count`. SEP-2106 is a Final MCP proposal, created on 2026-01-06, that relaxed the restrictions on tool input schemas, output schemas and structured results. All three demos were added to the `everything` server on the branch `olaservo/servers@sep-834-json-schema-2020-12`, and npm carries them as `@olaservo/mcp-server-everything-sep834@1.1.0-sep834.1`.